**Domain-restricted sharing and EFS customer-owned storage**

Domain-restricted sharing is a Google Cloud setting that allows IAM grants only to members of your own organization. It is the default in Google Cloud organizations created on or after May 3, 2024. It affects customer-owned storage for Claude Platform's Enterprise Frontier Safeguards (EFS, in beta), because the Terraform setup file for the bucket grants access to Anthropic's accounts. When the setting is on and the required accounts haven't been allowed, the apply stops with an error such as:

```text
One or more users named in the policy do not belong to a permitted customer.
```